A reviewer checking the math of a trade study needs to see both the raw scores and the normalized ones; otherwise even a correct weighted total can't be verified. The need arises because inputs rarely share a scale. A 1–5 engineer rating may sit beside raw simulation units and a 1–10 rating carried over from an earlier study. Converting everything to one comparable scale ahead of weighting, and displaying raw value, original scale and normalized value next to each other, is what the trade-study-report skill in Anthropic's Claude for Manufacturing plugin asks of Claude.